Once a notification arrives, the crop-forecast agent at a farming cooperative should take whatever jobs are waiting and then go quiet. The developer's first draft wrapped a hand-written polling function in `while True` and never exited.

The Python SDK for Claude Managed Agents (beta) has a poller for this. A webhook-triggered self-hosted worker calls it after `session.status_run_started` fires and iterates over claimed work items to drain the queue:

```python
async for work in client.beta.environments.work.poller(
    environment_id=environment_id,
    environment_key=environment_key,
    block_ms=None,
    reclaim_older_than_ms=2000,
    drain=True,
    auto_stop=False,
):
    ...
```

These are the settings in Anthropic's sample handler. `client` is an `anthropic.AsyncAnthropic` created with `auth_token=environment_key`, and the ID and key come from `ANTHROPIC_ENVIRONMENT_ID` and `ANTHROPIC_ENVIRONMENT_KEY`. In the loop body, pass each `work` to `handle_item()`, the method that downloads skills, runs tool calls and posts results back.